Yusuf, a mobile developer, saw Claude's first command get refused with `Sandboxing is disabled for the rest of this session`. The next commands went through, so he assumed the glitch had cleared.

The problem had not cleared. Bash sandboxing in Claude Code, which limits where Claude's shell commands write and which hosts they reach, failed to initialize. Claude Code refused the command Claude was attempting and then turned sandboxing off, so every later command from Claude in that session runs unsandboxed. Restarting Claude Code retries the sandbox.

Yusuf would prefer a refusal to an unconfined command, and the `sandbox.failIfUnavailable` setting provides that. With it turned on, the next time Bash sandboxing fails, Claude Code refuses sandboxed commands instead of running them unsandboxed.